`baseUrl(String)` on the `HttpRequest` builder no longer accepts `null` in the Claude API Java SDK release for API version `2026-10-21`. The `baseUrl(Optional<String>)` overload is removed in the same release, so pass a plain, non-null string:

```java
HttpRequest request = HttpRequest.builder()
    .method(HttpMethod.GET)
    .baseUrl("https://api.anthropic.com")
    .build();
```

On the built request, the getter `baseUrl()` still returns a `String`, and that value is never `null`.